A `TextResourceContents` object for a text file, under the Model Context Protocol (MCP) schema version 2026-07-28, is shown below. Its `uri` identifies the resource as `file:///example.txt`, its `mimeType` is `text/plain`, and its `text` holds the string "Resource content". Of these three fields, `uri` and `text` are required, while `mimeType` is optional and given when the type is known.

```json
{
  "uri": "file:///example.txt",
  "mimeType": "text/plain",
  "text": "Resource content"
}
```